A deli owner takes sandwich orders with extra toppings, sells picnic bundles, and prices cheese on the scale. Her developer needs to represent all of it for a shopping assistant.

In Claude Commerce Agents, the code in Anthropic's anthropics/commerce-agents repository, built-to-order products, bundles and menu items with modifiers are not variants (records that stand for a fixed option choice, such as a size). The customer's choices travel as request attributes or in the business's own cart extension, and the backend, which connects the agent to the deli's systems, prices them. The cheese needs different treatment. Quantity counts whole units, so goods priced by measured weight should be sold as fixed packs. Those packs may themselves be variants of one product.